**I assumed values written through the Claude Tag API take priority over whatever people click in the UI. One of mine got replaced anyway, with read-only mode on. Is that a bug?**

It is expected if the change was one that read-only mode allows. The Claude Tag API (beta, Claude Enterprise organizations only) gets no special priority: the later change wins. Read-only mode refuses certain manual changes in claude.ai and Slack, but any manual change that it allows can replace what you set through the API. Reply mode (`reply_mode`) is one example, since people may change it while the mode is on.

With read-only mode off, the exposure is wider. People can then replace any setting or any Bundle attachment.